**Catching broken references and drifted skills before a commit**

Four kinds of problem can be caught before a commit to anthropics/financial-services: a manifest that fails linting, a `system.file`, `skills.path` or `callable_agents.manifest` reference that does not resolve, a skill copy in `agent-plugins/<slug>/skills/` that no longer matches its `vertical-plugins/` source, and non-ASCII bytes in a `.ps1` file with no UTF-8 byte order mark (BOM). One command covers all four, and the repository's CLAUDE.md tells contributors to run it ahead of committing:

```
python3 scripts/check.py
```